Race conditions in concurrent code, memory leaks in long-running processes, input-handling security vulnerabilities and N+1 query patterns that hurt database performance are all problems a developer might miss, and Anthropic notes that code quality often degrades under deadline pressure. It says AI agents can spot such issues because they check each change against established patterns and best practices. This systematic analysis is one of the benefits Anthropic credits to agentic coding in its article on transitioning to the approach.